At two in the morning Rasmus, a site reliability engineer, finds that payments are failing and that he must work out how bad it is, tell people, and keep notes all at once. Anthropic's knowledge-work engineering plugin, from `anthropics/knowledge-work-plugins`, offers the `/incident` command for this. He starts it with a description:

```
/incident The payments service is returning 503s
```

The command runs an incident response workflow whose stages are triage, communicate, mitigate and write postmortem. In practice it triages the severity, drafts communications, and tracks the timeline as events unfold. The postmortem comes last: it is generated when the incident is resolved, so Rasmus gets that written account once payments are working again.